`kubectl apply` can install a Claude Enterprise MCP tunnel stack from `rendered.yaml`, the manifests rendered by `helm template`, in place of `helm install` or Argo CD. Kustomize can apply the same file. Both routes need the "Your own server certificate" option. After applying, check the rollout of the deployment.

```bash
kubectl apply -f rendered.yaml
kubectl -n mcp-tunnel rollout status deployment/mcp-tunnel
```